To learn why her wedding-seating planner is slow, a solo developer wants to push a few hundred sample guest lists through the Claude API and clock each one. This is a timed baseline run, and it is the costliest of the three ways to find where time goes, because every request in it is billed.

Two sources cost nothing in API charges and come first. The application's own timing logs are the cheapest: per-call timestamps and `usage` objects, rolled up per task. The source code is also unbilled, and it shows structural facts that no log contains. The baseline run should follow only after its expected cost has been estimated, from token counts in the logs or code and current pricing, and approved by whoever pays. If the spend is declined, the work continues with estimates.